**What does "medium" mean on a session?**

*First week with self-hosted Claude Managed Agents. I see a few sessions marked medium risk and I don't know what the label stands for.*

That label comes from risk detection, the feature that has Claude review your agents' sessions for risky behavior. Medium risk means that the agent tried to do something risky and was blocked.

Review those sessions too, even though the attempt was stopped. The daily email is sent when a check finds new high-risk sessions or pauses an agent, so make a habit of looking at the medium ones yourself. Each finding shows what the agent did, the evidence, and a recommended fix.